Priya maintains a build pipeline for a small game studio, and part of it has Claude Code run shell commands overnight with nobody at the keyboard. After an upgrade, one command that used to go through was refused, and when she ran the same task at her desk, she was asked to approve it first.

This matches a change in Claude Code 2.1.326, released on November 16, 2026. That version tightened Bash permission checks: some commands began to ask first, and in places where no one can answer, they were refused. The same release tightened permission checks in Code Mode, so more sandboxed commands ask or are refused there too.

Priya can confirm which version her pipeline has installed:

```bash
claude --version
```

On 2.1.326, a prompt at her desk and a refusal in the unattended run can both come from the stricter Bash check.